A law student's plan has to record what is being studied for, when, and at what pace. In Anthropic's claude-for-legal study-plan skill, `plan_type` (bar, law-school-exam or semester), `exam_date`, `jurisdiction` and `exam_format` (state-specific, NextGen or UBE) describe the exam. The dates `created` and `last_updated` track the file, while `weeks_to_exam`, `hours_per_week`, `days_per_week` and `mode` (normal or cram) set the pace. The plan's content lives in `phases`, `subjects`, `schedule` and `session_history`. All of these fields are saved to:

```
~/.claude/plugins/config/claude-for-legal/law-student/study-plan.yaml
```